Three tools, named `execute-read`, `get-all-routes` and `get-route-spec`, make up the tool list of a connector on the Claude marketplace that cannot place, close, copy or transfer anything. That connector is the official etoro connector, which connects a user's etoro account to Claude on a read-only basis.